**Threshold compaction block and the narrowed comparison**

A threshold compaction block, the result of compaction at a token threshold on the Claude API, limits what the prefix check compares. That check validates thinking blocks resent to models with preserved thinking, such as Claude Mythos 5.2. After the block, the API compares `system`, `tools`, and only the messages from the block onward. With async tools there is an addition: each tool call that was still running at the block is compared too, along with that call's last result before the block.